**When should my loop over Workspace members stop?**

*I'm paging through the Claude API's List Workspace Members endpoint and currently guess I'm finished by counting the items. Is there a proper signal?*

Read `has_more`. It is a boolean in the List Workspace Members response that indicates whether more results exist in the requested page direction. While it is `true`, there is more to fetch, and once it is `false`, you have reached the end in that direction.

The direction matters. If you are moving forward with the `after_id` cursor, `has_more` refers to results further ahead. If you are moving backward with `before_id`, it refers to earlier results. A forward loop therefore sends each response's `last_id` as `after_id` until `has_more` comes back `false`.